**Before I ask for one, what does a finished debate simulator from Claude look like? How is it organized?**

Claude Academy's debate practice example gives a concrete picture. There, Claude creates a Debate Practice Simulator as a React artifact, an interactive tool built with React, and it has three phases. The Research Phase comes first and produces a brief on the opposing arguments along with an opponent persona. The Practice Interface is where you answer challenges and get real-time evaluation. The Analysis Phase reviews your performance across the rounds. That three-phase layout describes this particular example, which came from a prompt asking for a tough opponent on any topic.